**The link works for three people and fails for the rest**

Elena, a marketing lead, posts a link to her campaign-brief setup for Claude in a team thread. Three coworkers open it without trouble. Everyone else sees a message that it isn't available.

Her setup is a Claude plugin, a package of skills, connectors and sub-agents, shared on a Team or Enterprise plan. Clicking "Copy link" in the plugin's Share dialog copies a link that opens the plugin only for people it has already been shared with. The link doesn't grant access by itself.

To let the others in, Elena goes to Customize > Plugins, clicks the "..." menu next to the plugin, selects "Share," enters their names or emails and clicks "Share." On Enterprise plans she can also pick a group, if the Share with groups toggle is on. The link then opens for them.